Oluwaseun manages a product team and sometimes checks builds himself. A developer told him to type `/mcp` in a terminal so that Claude could click through the app for him, but he would prefer switches and lists to typed commands. He wonders whether leaving the terminal means giving up the feature.

It doesn't. Computer use in the Desktop app is the same capability as computer use in the Claude Code CLI, which lets Claude open apps and control the screen, and it comes with a graphical settings page. In Desktop he enables it with a toggle in Settings and can block apps under **Denied apps** there. Desktop runs on macOS and Windows, while the CLI version is macOS only. The CLI uses the Desktop app's denied-apps list, which requires Claude Code v2.1.339 or later.